**`leaveOnPageUnload` and `preLoadWasm()` in Zoom's React sample**

`leaveOnPageUnload` is the Zoom Meeting SDK for Web option that handles cleanup in Zoom's official React sample, which uses no React lifecycle hooks such as `useEffect`. The zoom-meeting-sdk-web skill in the partner-built Zoom plugin notes this among its React gotchas. It also flags `preLoadWasm()`, which the sample calls at the top level of the module, as a module-scope side effect that may cause issues with server-side rendering (SSR).

```tsx
// Preload at module level (outside component)
ZoomMtg.preLoadWasm();

ZoomMtg.init({
  leaveOnPageUnload: true,
  ...
});
```